**Claude for Government Web import.** This feature of Claude Desktop copies a person's conversations, projects, and files from Claude for Government Web, the web app, into the desktop app. It is meant for anyone who worked in the web app and now uses Claude Desktop connected to Claude for Government. The import is found in Claude Desktop's **Settings**, on the **Import & export** page.